**I have a `ClaudeAgentOptions` object with my system prompt and tools all set up. How do I resume an earlier session without typing all of that out again? (Python)**

Copy the object with `dataclasses.replace` and change only `resume`. Then open a new `ClaudeSDKClient` with the copy and call `.query()`. The new client continues the earlier conversation from the transcript on local disk. Below, `expense_options` is your existing options object.

```python
from dataclasses import replace
from claude_agent_sdk import ClaudeSDKClient

async with ClaudeSDKClient(options=expense_options) as client:
    await client.query("Lunch with Acme, $47")
    turn1 = [m async for m in client.receive_response()]
session_id = turn1[-1].session_id

resume_opts = replace(expense_options, resume=session_id)
async with ClaudeSDKClient(options=resume_opts) as client:
    await client.query("What about $90?")
    turn2 = [m async for m in client.receive_response()]
```

Since the Claude Agent SDK keeps the transcript locally, resuming works after a restart but not on a different machine.